Does letting Claude reason after each tool result remain eligible for zero data retention? It does, although restrictions apply to Covered Models. HIPAA readiness eligibility holds as well, and the applicable endpoint is `/v1/messages`. Model support is a separate check, because only select models offer the capability, some as available and others in beta. The capability in question is interleaved thinking on Claude Platform.